Suppose an organization on Claude Platform has held an admin key for a while, and then the beta Safety Cases API becomes available to it. That older key still cannot list or respond to Safety Cases, and waiting won't change this, because access is not added to existing keys. The organization needs a Console Admin API key created while the API is available to it. One more exclusion applies: keys from a test organization are not given Safety Cases API access.